**Q: Odd one. We pushed `"allowedProviders": ["bedrock"]` by MDM for Claude Code, and now Cowork sessions on people's machines get refused. What's the connection?**

`allowedProviders` (Claude Code v2.1.285 or later) limits which API providers a managed machine may use. When Desktop is signed in to claude.ai, a Cowork session running directly on the user's machine counts as the `"anthropic"` provider. Your list omits `"anthropic"`, so that session is refused, and the same would happen with a managed settings file in place of the MDM policy.

Adding the value lets those sessions through:

```json
{
  "allowedProviders": ["bedrock", "anthropic"]
}
```

There is a trade-off to weigh first. With `"anthropic"` included, the list also allows sessions sent to Anthropic directly.